Which Agent Skills can this workspace use, and which of them came from Anthropic rather than from an upload? In the Claude Python SDK, one loop answers both by printing each Skill's ID, display name and source type. Pre-built and custom Skills appear together unless you pass `source="custom"`, which leaves just the custom ones. The method being iterated is `client.skills.list()`.

```python
client = anthropic.Anthropic()

for skill in client.skills.list():
    print(f"{skill.id}: {skill.display_name} (source: {skill.source.type})")
```